# Troubleshooting: Approve Connector Request returns 404 or 400

This entry covers `POST /v1/organizations/connector_requests/{directory_connector_id}/approve` in the Claude Admin API, part of the beta Connectors API for Claude Enterprise organizations (not Claude Console organizations or those with HIPAA readiness enabled). Error codes appear in `error.details.error_code`.

**The response is `404` although the path is correct.** Confirm that the request sends `anthropic-beta: ce-connectors-2026-09-16`. Without that header the endpoint answers as if it did not exist.

**The response is `400` with `connector_request_denied`.** The Connector Request has status `denied` and nobody is waiting on it, so enabling the connector would leave the status unchanged. Either enable the connector in claude.ai's settings, or remove any Connector Request Block (which prevents members from asking), wait for a member to ask again, and then approve.

**The response is `400` with one of the codes below.** These arise while the organization has no Connector for the directory listing.

| Error code | Cause | Remedy |
|---|---|---|
| `connector_requires_setup` | Enabling needs input that only claude.ai's settings can take; `details.setup` says which input | An owner enables it in claude.ai |
| `connector_previously_removed` | The organization enabled it earlier and has since removed it | An owner enables it in claude.ai |
| `legal_attestation_required` | The organization must accept legal terms each time it enables any connector | An owner enables it in claude.ai |
| `connector_unavailable` | It cannot be enabled in claude.ai either | Deny the request |

For the first three codes, the owner's action in claude.ai also approves the Connector Request. For `connector_unavailable`, denying the request is how the waiting members get an answer.